**Reviewing a PR: plain `variable` block passed into `secret_value_wo`. Approve?**

*The author says the argument is already write-only, so the variable needs nothing special.*

Ask for one change before approving. With the Anthropic Terraform provider (beta), the variables that supply write-only arguments should be declared with `ephemeral = true`. Write-only arguments are those whose values Terraform sends to the API without storing them in state or plans, and on `anthropic_beta_vault_credential` they include `token_wo` and `secret_value_wo`. The declaration looks like this:

```hcl
variable "service_secret" {
  type      = string
  ephemeral = true
}
```

The author then passes `var.service_secret` to `secret_value_wo`. If someone suggests marking a value as sensitive as a way to protect it, note that doing so hides a value from plan output but doesn't keep it out of state.